# Annotated command: attaching storage to an EFS project on Amazon Bedrock

With Enterprise Frontier Safeguards (EFS), retained prompts and responses live in storage that the customer controls: an S3 bucket and a KMS key. A platform that serves Claude to its own end customers through Amazon Bedrock registers that storage once the end customer's Bedrock project has been linked to their user profile. The setting belongs on every project individually and not on the platform's account.

```bash
aws bedrock put-project-data-retention-storage \
  --project-identifier "$PROJECT_ID" \
  --model-provider anthropic \
  --storage-destination customer_managed \
  --storage-configuration "kmsKeyArn=arn:aws:kms:us-east-1:111122223333:key/1234abcd-12ab-34cd-56ef-1234567890ab,s3BucketArn=arn:aws:s3:::amzn-s3-demo-bucket,s3BucketOwner=111122223333" \
  --region us-east-1
```

`--project-identifier` selects the end customer's project, while `--model-provider` is `anthropic` and `--storage-destination` is `customer_managed`. The configuration string packs three values:

- `kmsKeyArn` holds the ARN of the key.
- `s3BucketArn` holds the bucket's ARN, written like `arn:aws:s3:::amzn-s3-demo-bucket`, rather than its bare name.
- `s3BucketOwner` holds an account ID, not an ARN. It identifies the AWS account that owns the bucket, `111122223333` here.

A `ConflictException` from this call is a matter of timing: AWS has not yet received Anthropic's approval. Run the command again after a few minutes.

Saving storage and enrolling in EFS are separate steps. Enrollment comes next:

```bash
aws bedrock put-trusted-access-program-project-enrollment \
  --program-identifier anthropic-efs \
  --project-identifier "$PROJECT_ID" \
  --opt-in enabled \
  --region us-east-1
```

Running it with `--opt-in disabled` later turns EFS off for that project, and requests that keep naming the project can then fail with a 400 error.

The bucket and key saved here have to stay reachable. If either becomes unavailable, access must be restored within 24 hours. Past that point, the end customers who use that bucket and key, however many there are, can lose access to the models that EFS covers.